An internal investigation can feed three different next steps: HR deciding on discipline, leadership or the board making a governance decision, or a handoff to outside lawyers for litigation or a deeper look. Anthropic's claude-for-legal repository matches a summary type to each one. In its employment-legal plugin, the internal-investigation skill names them the HR summary, the Leadership/Board summary and the outside counsel briefing.